`retry-after` tells a Claude API client how many seconds to wait before retrying a request that was rejected with 429 (`rate_limit_error`). A value of 20, for instance, means a 20-second pause. The header does not appear on every 429. When the usage tier's monthly spend cap is the cause, the response has no `retry-after` header, and any retry fails until access resumes.